The siege skill of the math-proof plugin for Claude Code chooses its sub-agent names seat by seat, a seat being one of its three roles: judge, worker and deep worker. For each, the orchestrating session uses the bare name, such as `math-proof-judge`, if the agent list offers it, and otherwise the plugin-scoped name, such as `math-proof:math-proof-judge`. Mixing the two forms is fine, and the name used for each seat is recorded in state.md. A bare-named copy in the user's or the project's agents directory is meant to win, since that is how a user changes one seat's settings.